**The Connect card in lazy authentication**

The **Connect** card is the inline prompt that Claude shows in a conversation when a lazy-authentication connector's MCP server refuses a call to a protected tool, meaning one that needs the user's account. Public tools run without it. The user clicks **Connect** and signs in to the service in a popup. Claude then retries the same tool call automatically with the new token, and the turn continues with no context lost. If the user's organization has Enterprise Managed Auth configured for the connector, a silent token exchange replaces the card.